A long pause before the first reply about a large context in a Claude API app can come from two jobs being done by one request: after the user submits, the API creates the cache entry and generates the answer. That is how the first call goes under ordinary, non-speculative prompt caching. Shifting the first job into the period when the user is composing the question leaves the real request to read the cache and respond. The Claude Cookbook names this rearrangement speculative prompt caching.